A factory runs a maintenance-log summarizer on an aging server beside the production line. The same deployment reaches the Claude API from other machines, but this one is refused, and its wall clock has wandered by a couple of minutes.

The clock is a likely cause. Workload Identity Federation validates the time claims in the JWT that a workload exchanges for an Anthropic token. The expiry, `exp`, must be in the future, while `nbf` (not before) and `iat` (issued at) must be in the past. The allowed skew window is 30 seconds. When the workload host's clock has drifted, Anthropic rejects a token that is otherwise valid.

Decode the JWT, compare those three claims with the true time, and correct the host's clock. If `exp` has simply passed, confirm that the identity provider is projecting a fresh token and that the SDK is rereading the token file.